On a developer's own machine, the Anthropic TypeScript SDK can locate credentials without being told where they are. It uses the `ANTHROPIC_API_KEY` variable, the `ANTHROPIC_AUTH_TOKEN` variable, or a profile created through `ant auth login`. This is why `const client = new Anthropic();` is the preferred way to build a client for Claude Managed Agents work locally, with no key in the code. Writing `new Anthropic({ apiKey: "your-api-key" })` is for the case where a particular key has to be passed in.